A Claude Code session that is over its window may have crossed either of two kinds of boundary. One is what Claude Code believes to be the model's own limit, beyond which the API refuses requests; this is labeled `hard_limit`. The other is a compaction-policy window, which might match the model's limit or might not; this is labeled `compaction_window`. Neither label states whether the API accepts the next request. TypeScript Agent SDK applications (v0.3.232 and later) find the label at `over_limit.kind` on the `/context` type `SDKContextUsage`.

```typescript
// usage is an SDKContextUsage
if (usage.over_limit?.kind === "compaction_window") {
  console.log("Over a compaction-policy window");
}
```